**The prefix check punishes leftover workarounds**

The prefix check verifies that `system`, `tools`, and the messages ahead of a thinking block haven't changed. It matters when a conversation returns from a Claude model that rejects `role: "system"` messages, such as Claude Opus 4.7, to one that accepts them. Whatever you reshaped for the rejecting model must be reversed: send the complete stored history, the original system prompt, and the original tools. A request that keeps the workaround can fail the check and receive a 400 error.